Before a Slack rollout at a medical group, the privacy lead asks whether Claude could end up pulling records from the electronic health record (EHR). Claude Tag, Claude working in Slack channels with its own service accounts, holds no credential of its own for any external system until someone adds a connection. That someone is an Owner or, on an Enterprise plan, a Claude Tag admin or a channel manager. The group should leave the EHR and clinical tools unconnected, along with any system bearing protected health information (PHI). To verify, the privacy lead opens each approved channel's `Claude's access` table, which shows the resolved set of access. Members' personal claude.ai connectors are a separate path and need their own review.